**New to this. My plugins are in a git repo. Where do I list them so Claude Desktop on 3P finds them, and what does the list look like?**

Create `.claude-plugin/marketplace.json` at the root of the repository. This catalog file is what makes the repository a plugin marketplace, and it uses Claude Code's marketplace format. The example gives the marketplace a name and an owner, then lists one plugin with its name, its folder as `source`, and a description:

```json
{
  "name": "acme-internal",
  "owner": { "name": "Acme IT" },
  "plugins": [
    {
      "name": "expense-policy",
      "source": "./plugins/expense-policy",
      "description": "Answers questions about Acme travel and expense policy"
    }
  ]
}
```

Each further plugin gets its own entry in the `plugins` array.